At a wholesale bakery with an ordering chatbot, an admin batches several workspace edits together with a new destination for conversation records and case files. He wants to know what happens if that destination is rejected.

The setting is **Safety Case and Transcript storage**, part of Enterprise Frontier Safeguards (EFS, in beta) on Claude Platform, on the workspace's Data retention page in the Claude Console. At save time, Anthropic checks that the chosen bucket is set up for Transcripts and Safety Cases. A refusal stops the whole save, so his other edits in that save don't go through either.

He might also find no such setting. If the page doesn't show **Safety Case and Transcript storage** while the **Enterprise Frontier Safeguards** card is selected, the next step is to contact his Anthropic account team.